**Confirming that production cases may live in the repo**

Agreeing to draw eval inputs from a Claude app's production data is an earlier and more general decision than accepting the particular cases that get chosen. Once the final selection exists, the owner should confirm that exactly those inputs are acceptable to keep in the repository. The moment for this check is input approval, the sign-off where the owner reviews the eval's cases for how well they represent real traffic.